**Getting simulators back after an Owner disabled them**

To regain the live simulator view after your organization's Owner switched simulators off, the fix starts with a request to the Owner to re-enable the setting. Once they have, close Claude Desktop fully by quitting it, then open it again. The setting to name in your request is the **Mobile simulators** toggle, which affects the iOS Simulator pane, a public beta feature of Claude Code Desktop on macOS.